A direct HTTP request to `POST /v1/organizations/users/{user_id}/sign_out` is the fallback for signing a Claude Enterprise member out everywhere when the installed SDK or `ant` CLI version doesn't have this beta Admin API endpoint. The request has no body and must carry the beta header shown below. Without that header the API returns 400, and the error message names the value. The Admin API key and the `anthropic-version` header, omitted here, are also needed.

```http
POST https://api.anthropic.com/v1/organizations/users/user_01AbCdEfGhIjKlMnOpQrSt/sign_out
anthropic-beta: admin-user-sign-out-2026-10-08
```